**I assumed that using Claude through Google Cloud means Google operates the API. What's this "Anthropic managed" option?**

That assumption doesn't hold for this offering. Claude Models on Google Cloud (Anthropic managed), launched on October 22, 2026, is the Claude API operated by Anthropic, which you reach through your own Google Cloud project. Google Cloud handles two parts: Google Cloud IAM controls who has access, and Google Cloud Marketplace handles the billing.

Fast mode, the premium-priced option for faster output, became available for Claude Opus 5.5 on this platform the same day. Keep the name straight when you read about availability, because Claude Models on Google Cloud (Google managed) is listed as a different platform.